Every time Hana, a data analyst, uses a tool from her team's Claude Code plugin, she is sent to the browser to approve access. She approves, returns, and is asked to approve again.

The authentication reference in the plugin-dev toolkit's mcp-integration skill calls this an authentication loop and recommends three checks for an MCP (Model Context Protocol) server that uses OAuth, the browser-based consent method:

- Clear cached tokens by signing out and signing in.
- Check the OAuth redirect URLs.
- Verify the server's OAuth configuration.

Hana can do the first herself, and it works as a reset because Claude Code clears its stored OAuth tokens on sign-out. If the loop continues after she signs back in, the redirect URLs and the server's OAuth configuration remain to be examined, and she can take those two items to whoever runs the server.